Minutes-long builds don't have to hold up the rest of a turn's tool results. Imagine `claude-opus-5-6` requesting a build and two file lookups, all custom tools, in one Messages API response. Your next message answers all three together: ordinary results for the lookups, and for the build a first `tool_result` block carrying `"status": "running"`. The tool's definition stays unchanged, though `tools` must include the wait tool (`wait_20261101`). This first block is called a running result, and it's how async tools, available on Claude Opus 4.8 and newer, make a call async.